**Q: I assume the G&A schedule in the initiating-coverage skill is a straight copy of the sales and marketing one with the labels changed. Correct?**

Not quite. In Task 2 (Financial Modeling) of the initiating-coverage skill, from the equity-research plugin in Anthropic's financial-services repository, the General & Administrative (G&A) template has six rows:

```
G&A Headcount
G&A Comp per head
G&A Personnel Costs
G&A Other Costs
Total G&A
% of Revenue
```

The Sales & Marketing template has one more row, Marketing Spend, between personnel costs and other costs. G&A has no such line. The remaining structure matches: headcount, compensation per head, personnel costs, other costs, a total, and that total as a share of revenue.